**Q: Why does the employment-legal setup ask about our HR system before it asks for any documents?**

It needs to know where your leave data lives. In Anthropic's claude-for-legal repository, the employment-legal plugin's cold-start-interview skill opens Part 3 (seed documents, about 3-4 minutes) with one infrastructure question: do you have an HRIS, meaning a human resources information system such as Workday, BambooHR, Rippling, ADP or something else, that tracks employee leave, and does legal have read access to it?

The skill tells Claude to record one of two results. When an HRIS exists and legal can read it, Claude notes the system's name. In every other case the entry is "manual": no HRIS at all, an HRIS that legal cannot access, or an HRIS with no leave tracking module.